Searching the log tool for the word "reviewed" returns nothing, although a manager at a board game distributor remembers choosing that option for a control on Claude's Security posture page last week. The developer asked to find the record wonders whether it was lost.

The search term is the likely problem. Reviewed is an attestation value for an information-only control, and the Compliance API's Activity Feed records it as `completed` in the `status` field of an `org_security_control_attestation_updated` activity. The developer should filter on `status` equal to `completed`, then narrow by the `control` identifier, the `user_actor`'s `email_address`, and `created_at`. Because the activity does not say which kind of control an attestation is for, `completed` alone cannot show whether the person picked Reviewed on an information-only control or Completed on another control.